**Timeline of a sourcing event under supplier-quote-request**

The `supplier-quote-request` skill in Anthropic's Claude for Manufacturing plugin sets out a fixed order for taking a request for quote (RFQ) to suppliers.

**Before assembly.** After taking the trigger, the skill applies two hard stops. The drawing revision is checked against the item master in the plant's ERP system, and a mismatch blocks the request. ITAR or export-controlled technical data also blocks it, ahead of any assembly of the package.

**Assembly.** Alongside the drawing and specification at their verified current revision, the package gains a demand picture made of history, open demand and forecast volume. The current revision of the quality clause list is attached next, followed by the plant's standard commercial terms. A response schedule is specified together with a mandated bid format, whose purpose is to make the returned bids comparable by construction.

**Candidate selection.** Suppliers are drawn from the plant's approved list. Claude is told to flag loudly any supplier that is unapproved or single-source.

**First gate.** The buyer releases the package.

**Second gate.** The skill prepares one email draft for each supplier, and the buyer sends them.

**The waiting period.** Responses are tracked against the due date. For a supplier that has not answered, the skill writes a chase draft and does not close the event on silence.

**Evaluation.** Every returned bid is read into a single supplier-bid shape, with each field the supplier failed to supply listed. A comparison for each quantity break is computed in code and carries source references.

**Decision.** The skill makes a recommendation and gives its reasons. The buyer decides, and the skill records who decided and when.